**Q: If a caller of Anthropic's TypeScript SDK passes two options that contradict each other, the SDK should fail rather than just warn. Have I got that right?**

Yes. CLAUDE.md, the contributor guide in the anthropics/anthropic-sdk-typescript repository, says "Two options that conflict are an error, not a warning." It attaches a compatibility condition to that rule. Rejecting an option that the SDK used to ignore is a breaking change, so the option has to be deprecated first. A contributor who finds an option being silently ignored in a released version therefore starts with the deprecation and doesn't go straight to the rejection.